**Q: Another team owns an agent they created through the SDK. My deployment file needs to use it, and I have no file to link to. Options?**

Write the agent's ID where the path would go. The Anthropic CLI's `ant apply` (`ant` 2.18.0 or later) uses relative paths for the Claude Managed Agents resources that your files manage. For a resource outside those files, use its ID, such as `agent_01...` or `env_01...`. Anything else is sent as written.

```yaml
# frontmatter of deployments/nightly.md
agent: agent_01...                          # not managed by these files
environment_id: ../environments/cloud.yaml  # managed by these files
```

Avoid writing a file that describes the other team's agent just to have a path. `ant apply` cannot adopt a resource created elsewhere, so that file would create a second agent.